**Where's the switch to give Claude Science my Mac's GPU?**

In the Claude desktop app on an Apple silicon Mac, select **Also let code use your GPU** while turning on **Run directly on this Mac**. If that setting is already on, switch it off and on again. GPU access lets code escape the sandbox and do anything you can on the Mac, and it's unavailable if your admin requires a sandbox for Claude Code.

No such option? Connect the Mac with remote control, and answer yes when setup asks about the GPU and again if it asks to restart Claude Science. A restart stops any running code. Then ask Claude in the new chat to check GPU access. For a Mac connected over SSH, ask Claude how to turn the GPU on.